When Claude Enterprise invoices need to reach different people or carry a new purchase order reference, the update has to happen before the invoice is issued, because earlier invoices are unaffected. The place to do it is Organization settings > Billing, which holds the PO number and invoice recipients unless the plan is billed through AWS Marketplace. Owners, Primary Owners and custom roles whose Billing permission is "Can manage" can make the edit. If the fields are read-only, the request goes to an owner or to the organization's Anthropic account manager.